**Changing the fixer's model, prompt, or tools**

Adjusting the agent that fixes Sentry issues does not cost you the stored Sentry credential, since the one already in the Anthropic vault survives another run of `./agents/setup.sh`. That run calls `ant apply`, a command of the `ant` CLI, which updates whatever changed and writes the resulting IDs to `claude-lock.json` for the app to read. In the sentry-autofix quickstart from anthropics/claude-quickstarts, the edits to model, prompt, or tools go in `agents/issue-fixer/agent.yaml`.